`RawVideoCapture` is the class in the Zoom plugin's Windows example that captures raw video from the Zoom Video SDK. It inherits from `IZoomVideoSDKRawDataPipeDelegate` and overrides two callbacks, one for frames and one for status changes. Its header includes two SDK headers and uses the `USING_ZOOM_VIDEO_SDK_NAMESPACE` macro, as this excerpt shows:

```cpp
#include "zoom_video_sdk_interface.h"
#include "zoom_sdk_raw_data_def.h"

USING_ZOOM_VIDEO_SDK_NAMESPACE

class RawVideoCapture : public IZoomVideoSDKRawDataPipeDelegate {
public:
    void onRawDataFrameReceived(YUVRawDataI420* data) override;
    void onRawDataStatusChanged(RawDataStatus status) override;
};
```